**The `ptp` data in the healthcare fraud-detection skill seems to arrive in pieces with inconsistent file names. How does the loader cope with that?**

A glob and delayed ingest take care of it. The source for the `ptp` reference table in Anthropic's anthropics/healthcare fraud-detection skill is tab-delimited, has a 6-row banner header and ships as 4 files. Two of them end in `.TXT` and two in `.txt`.

The skill reads them with these settings:

```
glob:"*.[tT][xX][tT]"
opts:{skip:6, delim:'\t', columns:{…}}
```

The glob matches both spellings of the extension, `skip:6` passes over the banner, and `delim:'\t'` sets the tab separator. Ingest runs only on the fourth file, f4, so that all parts are present when the table is built.